**`the hook did not finish` and `the hook failed` in Code Mode**

`the hook did not finish` and `the hook failed` are two error texts that can accompany a refused tool call in Claude Code's Code Mode. In this experimental feature, Claude writes JavaScript that makes the tool calls. Both errors say the same basic thing: your `PreToolUse` hook, which checks a call before it runs, gave no decision. When Claude tells you that a call was refused, ask it for the error text to see whether it is one of these two.